For Sorbet type-checking against Claude API Ruby SDK v2 (API version `2026-10-21`), `OrHash` is found on the individual user, assistant, and system message classes, since `MessageParam::OrHash` is gone. A signature meant to take an instance of any of the three cannot say `Anthropic::MessageParam`, which now rejects instances. The type to write is `Anthropic::MessageParam::Variants`, and its beta name is `BetaMessageParam::Variants`.